Some events in a Claude Managed Agents session exist only to mark out activity for observability, as opposed to delivering a reply or a tool result. In the beta (header `managed-agents-2026-04-01`), two kinds of activity get wrapped this way for timing and usage tracking. Outcome evaluation is marked at its start, during its progress and at the end of a cycle by `span.outcome_evaluation_start`, `span.outcome_evaluation_ongoing` and `span.outcome_evaluation_end`. Model inference is marked by `span.model_request_start` and `span.model_request_end`. Together, these five are called span events.